Notes about each experiment on a warehouse picking assistant live in a chat thread, far from the scores. The developer wants the report itself to say which part of the system each attempt touched, and why.

In the hillclimb eval report, every attempt is a `Variant` in `state.json` (schema `hillclimb/v2`). Only `id` is required, with values such as `"baseline"` or `"v1"`. Optional fields include `label`, `description`, `target` and `change_rationale`. The `target` is one of `"system_prompt"`, `"skill"`, `"tools"` or `"code"`. The `change_rationale` is markdown, and the report renders it above the diffs.

```json
"variants": [
  { "id": "baseline" },
  {
    "id": "v1",
    "label": "Aisle lookup",
    "target": "tools",
    "change_rationale": "The lookup tool now explains **aisle codes**."
  }
]
```